**When a stricter value from a lower level wins in Claude Code**

Normally the highest settings level that defines a key decides its value. A small number of security keys break that pattern: the restrictive value holds no matter which file contains it. So if you set a looser value and Claude Code ignores it, look for a strict value in another file. An example is `disableClaudeAiConnectors`, where a `true` at project level remains in force.